**Q: Our CI runner gets wiped after each hill-climb round. Which files do we have to save so the HTML report can be rebuilt later?**

Copy each round's `vN/` directory to storage that survives the machine. The report builder for `/claude-api hillclimb` reads the files that the round has just written:

- `summary.json`
- `results.jsonl`
- `traces/`
- `change.*`

No additional artifact has to be produced for the report, so there is no export or conversion job to add to your pipeline. This holds for both the full viewer (`build-report.mjs`) and the lite builder (`build-report-lite.mjs`). Run the builder with `node` or `bun` on `.claude/hillclimb/<flow>/`, and only after the round's eval runner has exited.